**When to turn on Offline access**

**Offline access**, the setting that lets a Linked billing OAuth app (Claude Platform, beta) receive refresh tokens, should be turned on before your customers link. If you turn it on later, each customer who is already linked must approve again to give you a refresh token. You don't unlink them first.